**PHI got posted in a Slack channel where Claude Tag is active. How do we clear what Claude stored for that channel?**

Have an Owner of your Claude organization remove the channel's scope right away, which deletes that channel's transcripts and memory. In the admin settings for Claude Tag (the Claude app that works in Slack channels), go to the **Channels** tab under **Claude's access**, open the channel's page, and choose **Remove this scope** from the **⋯** menu, provided the menu lists that option. One thing survives this step. If the channel is public, Claude may have saved workspace notes from it, and these are stored with the workspace, so removing the channel's scope doesn't delete protected health information (PHI) held in them.